# MCP Infrastructure working group

The Infrastructure working group of the Model Context Protocol (MCP) focuses on shared project infrastructure and on automation that makes routine administration self-service. Its leads are David Soria Parra (GitHub `dsp-ant`), Den Delimarsky (`localden`), and Sambhav Kothari (`sambhav`). Unlike most MCP working groups, Infrastructure has no Discord channel listed yet.